**Handover memo: taking over latency work on our Claude API service**

You are inheriting the job of shortening our task time, and these notes cover how to think about it before you edit anything.

Start from this approximation of a task's wall-clock time:

> task time = calls × time to first token + output tokens ÷ output speed + everything else

Time to first token is the delay before a response starts, output speed is tokens per second, and "everything else" is whatever happens outside the model. Read term by term, it gives five options: make fewer calls, shorten time to first token, produce fewer output tokens, get faster output, or spend less time outside the model.

Use the equation to rank candidates and nothing more. It is first-order, so it tells you what to examine first without telling you whether a change works. A smaller model can finish later. A prefetch can delay the first token. Neither effect is visible until you measure.

Before building a shortlist, confirm which platform each service runs on, because the available latency levers differ by platform. Check for a framework too. On the Agent SDK or Managed Agents, the framework sets many of the levers, so your notes should state which ones our code actually controls.

One of our services has no eval. You can create one with this command:

```
/claude-api build-eval
```

Do that early. No latency lever on the Claude API is free, and a faster result means little if the answers got worse. Until an eval exists, treat each change as a proposal and label its timings "quality not checked".